**If I deny a usage request through the API, does the employee find out, or must I tell them?**

They find out unless you opt out. By default, Anthropic emails a Claude Enterprise member when their spend limit increase request is approved or denied, so an integration with no messaging of its own can leave the default in place.

If your own system tells members the outcome, pass `suppress_notification: true` on the Spend Limits API call to suppress that email. Both resolution endpoints accept it: `POST /v1/organizations/spend_limit_increase_requests/{id}/approve` and `POST /v1/organizations/spend_limit_increase_requests/{id}/deny`.